A systems administrator is preparing the coding assistant for his team. He has three questions: when agents running in the background ask for approval, whether a wildcard permission rule a colleague wrote is valid, and what protects the configuration from being lost.

Claude Code 2.1.20 changed all three areas. Background agents were changed to prompt for tool permissions before launching, so the request comes up front. Permission rules like `Bash(*)` became accepted and are treated as equivalent to `Bash`, which means the colleague's wildcard form has the same effect as the bare tool name.

Config backups also changed in 2.1.20. They became timestamped and rotated, with the 5 most recent kept. The stated purpose of this rotation is to prevent data loss.